# Four Company Profiles and Where Each One Sets Up EFS

A company that Anthropic has approved to offer Enterprise Frontier Safeguards (EFS) to its customers on Claude Platform still has to look at its own history before it proceeds. Each profile below leads to a different next move.

**Profile A: some customer traffic includes protected health information (PHI).** EFS isn't granted to an organization that processes PHI. The opposite declaration has a cost too, because confirming that an organization doesn't process PHI rules out HIPAA readiness for that organization. This company works out how to split the PHI traffic first and accepts the EFS terms afterward.

**Profile B: the company holds both a Business Associate Agreement (BAA) with Anthropic and Legacy Zero Data Retention (ZDR).** EFS goes in a new organization. Nobody at the company should confirm that the current organization is free of PHI. That holds in the Verification Portal (portal.anthropic.com), and it holds equally in conversations with the account team.

**Profile C: the organization processes PHI, and the admin is partway through the Verification Portal.** What happens next depends on what the portal offers. When it creates or links another organization for customer use, the rest of the setup takes place in that organization. When it offers no other organization, the admin goes no further and asks the account team.

**Profile D: the organization has EFS only for the company's own use, or had it that way in the past.** The company asks its Anthropic account team to confirm that it can offer EFS to customers before continuing past the access check. If it has no account team, the contact is the Anthropic sales team at claude.com/contact-sales.

One company can match several profiles, and each matching instruction then applies.